Client tool calls and server tool calls differ in who carries them out on Claude Platform. A client tool call is run by the developer's application, as with a custom `get_weather` function. A server tool call, such as one to `web_search`, is run by Anthropic on its own infrastructure. In both cases Claude determines when to use the tool and returns a structured call; the tool's kind then settles which party executes it.